**What does `slack_grid_channel` mean as a Claude Tag setting source?**

It concerns channels shared across a Slack Enterprise Grid. In the Claude API's beta Claude Tag responses, a setting source names the level that a value comes from. With `type: "slack_grid_channel"`, the value comes from the addressed channel as it is set up under another workspace of its Enterprise Grid. A channel shared across the Grid keeps one Slack channel identifier in every workspace that sees it, so the source refers to the same channel under a different workspace.

This source type has a `slack` member, of type `BetaClaudeTagSlackChannelIdentifiers`, which holds Slack's own identifiers for the channel under that other workspace.